# Checklist before you save EFS storage settings for a workspace

Run through these items before selecting an Amazon S3 bucket for a workspace under Enterprise Frontier Safeguards (EFS, in beta).

**Anthropic Human Review**

EFS needs Anthropic Human Review off, and two separate conditions allow that.

- [ ] Anthropic has approved your organization to turn it off. Without approval, an Organization Admin accepts the terms. When no terms are offered, ask your Anthropic account team.
- [ ] Your organization's policy doesn't require it. An **Ineligible** label on the **Enterprise Frontier Safeguards** card can be a sign of such a policy, and an admin has to change it.

A save can fail with an error that EFS needs Human Review off, or that Anthropic doesn't offer Human Review of data in your own storage. Either failure leaves the settings as they were. If both boxes are ticked and you see the error anyway, reload the page and save again, and contact the account team if it comes back.

**Transcripts and Safety Cases**

- [ ] The bucket's roles don't have fixed names such as `anthropic-efs-ingest`. If they do, change to a new bucket, and don't use the setup file to update the old bucket's setup. On Claude Platform on AWS, ask your account team before doing anything else.
- [ ] The new bucket is chosen under both **Sealed Safety Data storage** and **Safety Case and Transcript storage**.
- [ ] The file from the dialog has no fixed role names. If it has them, leave it unrun and contact the account team.

**Sealed Safety Data only, on Claude Platform**

- [ ] **Safety Case and Transcript storage** is set to **Not copied to your storage**. Contact the account team if the page lacks that choice.